# Why Claude Desktop asks for consent to a Google Cloud project value

A consent prompt for Vertex AI project settings appeared in Claude Desktop starting with v1.40609.0 (2026-08-27), and whether it shows depends on who set up the bootstrap URL that serves the configuration. If the user configured that URL, consent is required. If device management set it, or `trustBootstrapDelivery: true` covers it, no prompt is ever shown. The project values also have to fit `^[a-z0-9][a-z0-9.:-]*$`: a lowercase letter or digit first, then lowercase letters, digits, dots, colons or hyphens. The two keys marked `consentRequired` this way are `inferenceVertexProjectId` and `inferenceVertexWorkforceUserProject`.